An account manager starts a small group chat in Slack with two teammates, a contact at a client company and Claude, asks for a recap, and gets no answer. Claude Tag, which is Claude working in Slack on Team and Enterprise plans, doesn't answer a group DM that includes someone from another company through Slack Connect. It also doesn't answer a group DM in a workspace still set to Legacy or, on Slack Enterprise Grid, one whose members share no workspace. Slack guests are handled separately: outside Enterprise Grid, a group DM with a guest in it follows the guest setting, and under its default, `Restrict`, Claude Tag posts its guest notice instead of answering. To avoid the Slack Connect rule, he can start a group DM without the client contact.